How does a team that grades code-review bots add a tool to its reviewer and still rerun last month's benchmark against the old setup? One developer has been keeping copies named "reviewer-2" and "reviewer-3".

Claude Managed Agents versions an agent in place, so copies aren't needed. Send the change to `POST /v1/agents/{id}`. An update that changes the agent creates a new immutable version, and sessions that are already running keep the version they were pinned to at creation. For a reproducible benchmark, pin the version in the `agent` field of `POST /v1/sessions` with `{type: "agent", id, version}`. The string shorthand, such as `agent: "agent_abc123"`, uses the latest version.

One exception applies to an agent managed with `ant apply`: edit its file and re-run the command, because an update made outside the files makes the next `ant apply` refuse to run.